**Running Claude Code without command execution or web fetching**

Someone who wants a Claude Code session that cannot run commands or code, cannot use `WebFetch`, and cannot reach outside the working directory with its file tools has had a single switch for this since release 2.1.248. In such a session `bypassPermissions` is refused, and the user, project and local settings files are ignored. A removed tool stays available only if it is named in `--tools`. The switch is the `--restricted` flag, or its environment variable form:

```bash
CLAUDE_CODE_RESTRICTED=1
```